**The Managed Agents path in Claude Commerce Agents**

Managed Agents is the hosted option among the three ways to run the agents in Anthropic's commerce-agents repository. The hosted agent works over the same skills and contracts as the Messages API and Agent SDK paths, and it calls your MCP server. The script `scripts/deploy_managed_agent.sh` takes the agent's directory, either the shopping one shown here or its `merchant-agent/...` counterpart, and it deploys when `--live` is added.

```bash
scripts/deploy_managed_agent.sh shopping-agent/managed-agents/shopping-agent   # or merchant-agent/...; --live deploys
```